**`grant_type=client_credentials` with a federated assertion (AKS, Python)**

`grant_type=client_credentials` is the grant that an Azure Kubernetes Service (AKS) pod uses in the first hop toward the Claude API. The pod posts a form to Microsoft Entra's token endpoint, sending the Kubernetes-projected token as `client_assertion`. `<APP_ID>` is the audience app registration's client ID, and the Entra token comes back in `access_token`.

```python
import os
from pathlib import Path

import requests

federated_token = Path(os.environ["AZURE_FEDERATED_TOKEN_FILE"]).read_text()
response = requests.post(
    f"https://login.microsoftonline.com/{os.environ['AZURE_TENANT_ID']}/oauth2/v2.0/token",
    data={
        "client_id": os.environ["AZURE_CLIENT_ID"],
        "grant_type": "client_credentials",
        "scope": "api://<APP_ID>/.default",
        "client_assertion_type": "urn:ietf:params:oauth:client-assertion-type:jwt-bearer",
        "client_assertion": federated_token,
    },
    timeout=5,
)
response.raise_for_status()
entra_token = response.json()["access_token"]
```